# How to install and authorize the Accounting Email Listener

These steps prepare the Accounting Email Listener, the Python Gmail-labeling script in the email-agent directory of anthropics/claude-agent-sdk-demos, for its first run.

**1. Turn on the Gmail API.** In Google Cloud Console, create a project or select an existing one. Open "APIs & Services" > "Library", search for "Gmail API" and enable it.

**2. Create credentials.** Under "APIs & Services" > "Credentials", click "Create Credentials" > "OAuth client ID" and choose "Desktop app" as the application type. Download the result as `credentials.json` and put it in the email-agent directory.

**3. Install dependencies.** The setup script does this in two commands:

```bash
chmod +x setup_listener.sh
./setup_listener.sh
```

The manual equivalent builds a virtual environment:

```bash
python3 -m venv venv
source venv/bin/activate
pip install -r requirements.txt
```

**4. Keep secrets out of Git.** Both `credentials.json` and `token.pickle` (the Gmail token created in step 5) hold sensitive data and must never be committed to version control. Ignore them, along with the tracking file `processed_emails.json`:

```bash
echo "credentials.json" >> .gitignore
echo "token.pickle" >> .gitignore
echo "processed_emails.json" >> .gitignore
```

**5. Run it.**

```bash
source venv/bin/activate
python accounting_email_listener.py
```

The first time, a browser opens for Gmail authentication. Grant the permissions it asks for, and the listener stores the resulting token in `token.pickle` for future use.